The copyright-access notice is an entry in the Cowork session timeline, added in Claude Desktop v1.19367.0 (2026-07-07). It appears when Claude in Chrome first operates on certain news publisher sites. The trigger is limited to those particular sites and to the first time Claude in Chrome works on them.